A developer at a small agency has an improvement in mind for the Anthropic Terraform provider, but she has never sent code to the project and wants to do things in the expected order. The repository anthropics/terraform-provider-anthropic lays out six steps for a pull request:

1. Fork the repository and create a branch from main.
2. Make the changes, following the project's code style guidelines.
3. Add or update tests as appropriate.
4. Update documentation if the change affects public APIs or user-facing behavior.
5. Run the test suite and confirm all tests pass.
6. Open a pull request with a clear description of the change and its motivation.

Step 4 is conditional. Her change alters something users will see, so she updates the documentation before running the tests.